Ingrid tests a Windows meeting app for a university. She is drawing up test cases for small-group sessions and needs to know what the person running the meeting, their deputy and an ordinary student should each be able to do.

The breakout rooms guide in the partner-built Zoom plugin, in Anthropic's knowledge-work-plugins repository, lists typical role combinations for the Zoom Windows Meeting SDK, where one user can hold several roles at once:

- **Host**: Creator + Admin + Data
- **Co-host**: Admin + Data
- **Regular participant**: Attendee + Data

Creator creates and configures rooms, Admin manages running rooms, Attendee joins an assigned room, and Data reads room information. Under these combinations, Ingrid should expect a co-host to manage running rooms but not to create them, and all three users to read room information. The guide labels the combinations typical.